Removing a server and connecting it again is the way to alter three values on a Claude Tag authorization server connection. Reconnecting has a side effect: any limits under **Methods** or **Path prefixes** are absent from the new connection until an admin enters them again, so note them beforehand. An admin who wants Claude to request different OAuth scopes, target another API, or use a different list of paths has to take this route. The three values are **Scope**, **Resource** and **Allowed API paths**.